**Can I just enroll in Claude Frontier Academy like an open online course? I'd happily work through it on weekends.**

No, it doesn't work as open enrollment. Anthropic's Claude Frontier Academy is nomination only, with a high bar for every program, so your organization would need to put you forward. The format also differs from working through a course alone. Its programs are designed by Anthropic practitioners and grounded in real work, and they run in small cohorts in which you learn with peers from other leading organizations. They lead to an Anthropic credential that, in Anthropic's words, "proves capability." In the first program, the Frontier Deployed Engineer Residency, the opening intensive includes three days in person.